**Why some sandboxes vanish and others pause**

Olu, a data engineer, watches the cluster where his team runs self-hosted sandboxes for Claude Managed Agents. After a run, some sandboxes disappear while others stay suspended, and he has been drafting a cleanup job to even things out.

Both results are intended. Inside each sandbox pod, the `worker` container runs this command for that one session:

```sh
ant beta:worker run
```

It works on a `/workspace` volume, as a different user from the `fetch` container that proves the pod's identity. The worker holds neither proof of identity: not the service-account token used on the upstream Agent Sandbox controller, and not the nonce (a random per-sandbox value) used on the GKE add-on. When the worker exits, the `cma-dispatcher` deletes the sandbox if the session is over and suspends it otherwise. A suspended sandbox therefore belongs to an unfinished session.